According to vendor-agreement-review, a skill in Anthropic's commercial-legal plugin, the data processing agreement (DPA) is where a vendor contract's real data terms are found. The skill lists five of them: subprocessor rights, breach-notification timing, data-return mechanics, standard contractual clauses and audit rights. It follows, in the skill's own note for the review memo, that a data-protection analysis carried out without reading the DPA is only partial.